Progress updates for async tools on the Claude Messages API report new output from a call that is still running. Anthropic's async tool loop tutorial sends none, and adding them takes two changes. First, the code that waits for and collects results handles only calls that finish, so it must also handle new output. Second, the helper that adds results to the history (`add_results` in Python) has to distinguish a call's first running result from a progress update, although `status` is the same in both. When the helper skips an update, keep its output and send no request.